**`thinking_dropped` with `prefix_binding_mismatch` in the self-test**

A `thinking_dropped` entry in `input_transformations` is the Claude API's report that a thinking block was removed on a preserved-thinking model such as Claude Fable 5.2. In the default self-test of the Python probe `drop_block_probe.py`, which sends the `thinking-binding-controls-2026-08-01` beta, the replay with an edited first user message should produce exactly one such entry. Its reason says that the history before the block no longer matches the block's signature. On the Claude API, the diagnosis header also names the pattern of the edit.

```text
entry:   {"type": "thinking_dropped", ...}
reason:  "prefix_binding_mismatch"
header:  pattern=first_message_rewritten
```